A development environment for Claude Managed Agents may need package managers and MCP servers while its network access otherwise stays limited. That combination is written `networking: { type: "limited", allow_package_managers: true, allow_mcp_servers: true }` and placed next to `type: "cloud"` in the environment's `config`. TypeScript code then hands the `config`, together with a `name` like `"my-dev-env"`, to `client.beta.environments.create`.